A denied path should not be removable or renamable through the directory that contains it. Anthropic Sandbox Runtime (srt) on Windows prevents that with two measures working together: `FILE_DELETE_CHILD` is withheld from the write grant on the working tree, and the parent of each denied path receives an inheriting `FILE_DELETE_CHILD` DENY entry. The path itself carries an inheriting DENY access control entry (ACE). Both deny entries are written for paths listed in `filesystem.denyRead` or `filesystem.denyWrite`.